Searching for one shared `wss://...` address to use with Zoom WebSockets event subscriptions turns up nothing, because no generic endpoint works for everyone. Each connection instead depends on parameters specific to the developer, namely the subscription (`subscriptionId`) and an access token. That explanation comes from the "Common Issues" WebSockets troubleshooting guide in the partner-built Zoom plugin for Claude, found in Anthropic's knowledge-work-plugins GitHub repository, which points readers to its `connection.md` file on this topic.